When responders in a Claude Enterprise organization need wider access during an incident, group membership can supply it. Create an incident-responders group ahead of time and let its custom role carry the extra access. Each responder then joins the group only while the incident lasts. The response confirms the membership through its `user_id` and `rbac_group_id` fields. The Python SDK performs the join with `rbac_groups.members.add`, passing the group ID first:

```python
client = anthropic.Anthropic()

membership = client.beta.organization.rbac_groups.members.add(
    "rbac_group_01UvWxYzAbCdEfGhIjKlMn", user_id="user_01AbCdEfGh"
)

print(membership.user_id, membership.rbac_group_id)
```